`edit` and `write`, the agent's tools for changing files, touch only the on-disk copy of a memory in a self-hosted Claude Managed Agents sandbox (beta). Getting the change into the memory store is the worker's job, done at its next sync or, on an SDK worker (`EnvironmentWorker`), when the session goes idle. Until then the change can be lost in two ways. A worker that is killed instead of stopped never uploads it. The final sync, which can run for up to 60 seconds, also loses whatever it has not uploaded by then.